A comedian is making a three-part promo for her show and tells Claude, "cut to close-up at the punchline." She wants the shots to tighten as the joke builds.

Those words are an explicit opt-in under the QuickDesign skill in the anthropics/claude-plugins-community repository. The skill tells Claude to use a cinematic framing progression, meaning a change of starting framing from one Seedance segment to the next, only when the user asks for it. Requests like "cinematic angle changes" and "alternate angles each segment" also count. Claude is not to apply the progression silently; without such a request, all segments share the same framing. The skill's example progression is:

```
Seg 1 first frame: "Wide medium shot framing chest-up, environment visible"
Seg 2 first frame: "Medium close-up framing shoulders to top of head"
Seg 3 first frame: "Close-up framing face only, eyes and mouth dominant"
```

The prompts still contain no camera-motion verbs.